Fifteen minutes is the final wait before a platform sends requests from a project newly enrolled in Enterprise Frontier Safeguards (EFS), which is in beta on Claude Models on Google Cloud (Google managed). Three things precede that wait. First, the Anthropic account team confirms that Google has enrolled the project in EFS. After that confirmation, the platform enables each Claude model it plans to call in Model Garden, and it turns on the Google Cloud service named `aiplatform.googleapis.com`.